**Which Claude models can filter web search results with code?**

*I read that Claude can prune search results before they fill the context window. We run a mix of models, including `claude-opus-4-5-20251101`. Does every model with web search get that?*

It doesn't reach all of them. The feature is called dynamic filtering, and it ships in the `web_search_20260209` and later versions of the web search tool. It is available with Claude 4.6 and later models, and with Claude Mythos Preview. That range includes `claude-opus-4-6`, `claude-sonnet-4-6` and `claude-opus-5-6`. Your `claude-opus-4-5-20251101` supports the web search tool itself, as does `claude-haiku-4-5-20251001`, but both come before 4.6 and fall outside the dynamic filtering range. Check model support for search and for filtering as two separate questions.